**I'm writing an internal wiki page on Claude's `effort` parameter. Where do I get trustworthy per-model details?**

Take them from the live Models API or Anthropic's current documentation. Those are the places to answer whether a given Claude model accepts `effort`, which levels it supports, and what happens when `thinking` or `effort` is omitted.

Be careful about copying the answers into the wiki as fixed facts. Per-model defaults and parameter support change across releases, so a table that is right today can mislead a teammate after the next release. A sturdier page tells readers which questions to ask and points them to the Models API or the current documentation for the model that they are about to use, so nobody assumes a value.